A TRES Finance rollup rule that has been doing its job shows only a few recent un-rolled sub-transactions in an impact preview, since everything it already rolled up is left out. Judging an existing Active or Pending rule takes a second number, the rollups produced so far:

```graphql
subTransaction(type_In: ["rollup","rollup_fee"], typeId: "<rule_id>") { totalCount }
```

Claude gives this total next to the count of new sub-transactions currently matched, and does not call the rule useless over a low preview. The procedure belongs to Mode B (standalone review) of the tres-rollup-review skill in the TRES Finance plugin for Claude Code.